The tool loop in a translation agency's assistant stores one reply per call and marks the call closed. That held up until the developer added a tool that translates a whole manual, which halts the chat with Claude Sonnet 5 for a quarter of an hour.

The halt comes from how ordinary calls work on the Messages API: a call gets one result, and the conversation stops until it arrives. An async tool call is different because it gets more than one result. The first is a `tool_result` block with `status: "running"`, which lets the conversation continue during the translation. A later `tool_result` block for the same call carries the finished manual. The developer's loop therefore has to allow several results for one call. Async tools are stable and support Claude Sonnet 5.